**Asking for more or fewer second-model reviews in Claude Code**

To get a second model's review at a particular point in a Claude Code task, write the request in plain language, for example `consult the advisor before you continue`. The same approach adjusts frequency: your instructions can say that consultations should happen more or less often. Looking for a configuration option will not help, since Claude Code offers no setting to limit or compel these calls. The tool being requested is the advisor, which is deprecated and is asked for like any other tool.